The release is due on Friday, and a backend developer named Jonas is reviewing .NET code he did not write. He is unsure whether one call takes the arguments it is being given, and he suspects another has been marked for retirement.

Checking this is the job of the `microsoft-code-reference` skill in the Microsoft Docs plugin for Claude. The skill validates SDK code, meaning code that uses a software development kit, against official API references and working examples. It confirms three things before code ships: method signatures, parameter types and deprecation status. Jonas's doubt about arguments falls under the first two, and his suspicion about the retired call falls under the third.

With the plugin installed, he can put a direct check to Claude, such as "Verify that the method HttpClient.GetStringAsync exists in .NET 8".